`styles.default.document.run.font` is where the `docx` JavaScript library sets a document's default font. The docx-js.md tutorial in Anthropic's Resume Generator demo uses Arial there, together with a `size` of 24. A `size` value is twice the point size, so 24 gives 12pt, 28 gives 14pt and 32 gives 16pt.

```javascript
styles: {
  default: { document: { run: { font: "Arial", size: 24 } } } // 12pt default
}
```